A single-agent system runs one LLM in one context window with all the tools, according to Anthropic's January 23, 2026 article "Building multi-agent systems: When and how to use them." A multi-agent system, by contrast, splits the work across several agents that have separate contexts. That split adds capacity but costs more tokens and more coordination. Anthropic makes the case for starting with the single agent, on the grounds that a well-designed one with appropriate tools can accomplish far more than many developers expect.